**I assumed a task costs about the same whether my team does it in chat or in Claude Code. Our Enterprise numbers say otherwise. Why?**

The assumption doesn't hold, because consumption varies by surface. Claude Code and Cowork are agentic surfaces, meaning Claude takes many steps on its own to complete a task. That adds up to more work behind the scenes than one chat exchange involves, so a task on either surface tends to consume more tokens, the small chunks of text Claude counts while reading and writing. Under a typical Claude Enterprise agreement, token consumption comes out of an organization-wide pool, so heavier use of Cowork or Claude Code tends to draw more from that pool than the same number of chat exchanges would.